**Briefing: the seven escalation best practices in Anthropic's customer-support plugin**

The customer-escalation skill, part of Anthropic's customer-support plugin in the anthropics/knowledge-work-plugins repository on GitHub, turns a support issue into a structured brief for engineering, product or leadership. It closes with seven best practices, in this order:

1. Always quantify impact.
2. Include reproduction steps for bugs.
3. Be clear about what is needed.
4. Set and communicate a deadline.
5. Maintain ownership of the customer relationship even after escalating the technical issue.
6. Follow up proactively.
7. Document everything.

The first four concern what the escalation says, and the skill attaches a short reason to each of them.

Impact should always be quantified because, in the skill's words, "vague escalations get deprioritized."

Reproduction steps are the instructions that let someone else trigger a bug. The skill calls them "the #1 thing engineering needs," so an escalation about a bug should contain them.

Clarity about the request matters because "investigate," "fix" and "decide" are different asks. The receiving team should be able to tell which one is meant.

A deadline has to be both set and communicated. The skill's reasoning is that "urgency without a deadline is ambiguous."

The fifth and sixth practices describe how the support agent behaves once the brief has been sent, and the seventh covers the record kept of the escalation.